An AWS customer building a product for Portuguese and Japanese speakers has three ways to reach Claude, and they are not identical for multilingual use. If the Messages API is all the product needs, any of the three works with all Claude models, including Amazon Bedrock and Amazon Bedrock (bedrock-runtime). Neither Bedrock offering lists Managed Agents for multilingual support, Claude's capability to work across languages. The AWS option that lists Managed Agents in addition to the Messages API is Claude Platform on AWS.